`matter-workspace` is the skill in the Regulatory Legal plugin for Claude that manages matter workspaces. It supports five operations: create, list, switch, close, or detach the active matter (practice-level). The plugin's listing in the Claude marketplace says to use the skill when working across multiple clients or matters, where the context of each engagement is a concern.